**Session resource types `file` and `github_repository`: where they work**

In Claude Managed Agents (beta), the `file` and `github_repository` session resources belong to the cloud environment, where Anthropic manages file and GitHub repository mounting for the session's container. A self-hosted sandbox, which runs on your own infrastructure through a worker program that you operate, supports neither type. There you stage the agent's input files yourself, and mounting a GitHub repository is your responsibility as well.